Volunteers at a community radio station are writing an onboarding checklist for a Claude API project that drafts program schedules. Their laptops run a mix of Linux, macOS, and Windows with Windows Subsystem for Linux (WSL), and each person needs to sign in to Claude from their own machine.

That sign-in uses `ant`, the command-line tool for the Claude API, so step one of the checklist is installing it. A single command covers macOS, Linux, and WSL:

```bash
curl -fsSL https://platform.claude.com/install/ant.sh | sh
```

Mac users who manage software with Homebrew have an alternative:

```bash
brew install anthropics/tap/ant
```

The Homebrew route is for macOS, so the checklist points Linux and WSL volunteers to the curl command. Step two is `ant auth login`, which opens the browser to sign in. Anyone who signs in inside WSL also runs their code there.